Enterprise Frontier Safeguards (EFS, in beta) on Claude Platform on AWS has customers bring their own storage and store their own data, under their own access policies and audit logging. The customer provides storage for Sealed Safety Data (encrypted prompts, responses, and model reasoning), Transcripts (readable prompt-and-response copies), and Safety Correspondence (Safety Cases, Safety Notices, and Safety Case Responses). Anthropic deletes prompts and responses promptly after the relevant response has been generated and they are written to the customer's bucket.